**`created_at[gte]` and `created_at[lte]`**

`created_at[gte]` and `created_at[lte]` are optional query parameters of List Agents (`GET /v1/agents`) in the Claude API's Managed Agents beta. Each takes a string in date-time format. The first keeps agents created at or after the supplied time, and the second keeps agents created at or before it. Both are inclusive, so an agent created exactly at a boundary is returned.

```bash
curl -g "https://api.anthropic.com/v1/agents?created_at[gte]=2026-03-01T00:00:00Z" \
    -H 'anthropic-version: 2026-10-21' \
    -H 'anthropic-beta: managed-agents-2026-04-01' \
    -H "Authorization: Bearer $ANTHROPIC_API_KEY"
```